A product photographer shot a backpack from nine angles and wants to feed every frame into an image edit, reasoning that more pictures mean more accuracy.

There is a practical ceiling. The QuickDesign skill, published in the anthropics/claude-plugins-community repository, says that for nano-banana-2 multi-reference image edits, up to about 5 references is well supported. A reference is a photo passed to `quickdesign image generate --model nano-banana-2` with the repeatable `--reference-image` flag. Beyond roughly five, the skill says, the model starts dropping subtle ones, and its advice is to pick the most informative angles.

For the photographer, that means choosing views that each show something the others don't, such as front, top and a detail close-up, rather than attaching all nine. If a presenter's photo is also passed for identity, it takes one of those reference slots.